**Full options for the threat-modeling agent in the Cookbook's vulnerability detection recipe?**

The Claude Cookbook recipe of April 22, 2026 configures it in the Python Claude Agent SDK like this:

```python
MODEL_NAME = "claude-opus-4-7"
TARGET_DIR = Path("vulnerability_detection_agent/canary").resolve()

tm_options = ClaudeAgentOptions(
    model=MODEL_NAME,
    cwd=str(TARGET_DIR),
    system_prompt={"type": "preset", "preset": "claude_code", "append": ENGAGEMENT_CONTEXT},
    allowed_tools=["Read", "Write", "Edit"],
    disallowed_tools=["Bash"],
    permission_mode="acceptEdits",
)
```

`TARGET_DIR` is the folder that holds the code under review, and it is passed as a string to `cwd`. `ENGAGEMENT_CONTEXT` is a text block recording the scope of the assessment, appended to the Claude Code preset system prompt. The agent is allowed `Read`, `Write` and `Edit` under the `acceptEdits` permission mode, while `Bash` is disallowed. Pointing `TARGET_DIR` at real code requires authorization to assess it.